**Backward compatibility of SEP-3398**

SEP-3398, the Release Cycle Updates proposal accepted on 2026-10-14, changes how the Model Context Protocol (MCP) handles contributions and releases, and nothing in the protocol itself. It introduces no protocol messages, no schema changes, no version-negotiation changes, and no new requirements for deployed clients and servers. Existing date-based specification versions remain valid.